**I already know the security model for self-hosted sandboxes. Can I carry it over unchanged now that we're hosting the Managed Agents service too?**

It still applies to self-hosted Claude Managed Agents, but two things change.

First, the duties that the self-hosted sandboxes security model gives to Anthropic become yours. These include securing the server, hosting memory stores and detecting unusual usage.

Second, separation between trust levels has to go further. For self-hosted sandboxes, the suggestion is a separate workspace and environment for each trust boundary. Once you host the service, every trust level needs a deployment of its own, where a deployment means one or more servers, their database and your sandboxes. Two trust levels therefore mean two deployments.